Biomni is freely accessible to scientists around the world at biomni.stanford.edu. Anthropic's customer case study attributes this free access to the collaboration between the Biomni team and Anthropic. Biomni is an AI agent, built on Claude by Stanford researchers, that automates biomedical workflows such as literature reviews, bioinformatics analysis and experimental protocol design.